**I changed someone's seat tier by hand on the Users page in Claude for Government, and later it had changed back. What's going on?**

With directory provisioning connected, provisioning is the source of truth. Any seat tier you set manually on the Users page, including **Unassigned**, can be overwritten at the next reconciliation, the pass that applies your identity provider's pushes and your group mappings to the user list. Roles set manually there can be overwritten the same way. For a change that lasts, make it in your directory, for example by changing the person's group membership, or adjust the mappings on the Group mappings page of the organization admin portal.